The Message Batches API supports up to 300k output tokens on certain models when a request carries this beta header:

```
output-300k-2026-03-24
```

The listed models are Claude Opus 5.5, Claude Opus 5, Claude Sonnet 5.5, Claude Sonnet 5, Claude Haiku 5.5, Claude Opus 4.8, Claude Opus 4.7, Claude Opus 4.6 and Claude Sonnet 4.6. Claude Haiku 4.5, whose max output on the synchronous Messages API is 64K tokens, does not appear on that list.